Game developer Luca added his studio's tools folder to his project's local settings, started a session, and found none of its skills. Listing the folder was only the first of three steps that Claude Code v2.1.349 or later requires for loading skills, commands and subagents this way.

1. List the folder under `permissions.additionalDirectories` in the project's `.claude/settings.local.json`. This is already done if he saved it in this project with **Yes, and remember this directory** in `/add-dir`.
2. Start Claude Code inside the listed folder, accepting the trust dialog if one appears.
3. Start Claude Code in the project. Should the trust dialog appear there, accept it and then restart Claude Code.

The folder must sit outside his other working directories. If the project isn't in a Git repository, or Git has ever tracked `.claude/settings.local.json`, Luca uses `--add-dir` instead.